# Design note: unattended work in Claude Desktop on third-party deployments

Scheduled tasks, scheduled runs and resumed sessions can act while no one is watching. Claude Desktop v19.39161.1 (2026-12-17) changed several rules for such work on third-party (3P) deployments, and an automation plan should account for each.

**Connector writes may go through without a card.** With Auto in the Claude tab, the release handed the decision on most write tools of built-in connectors to Auto's safety check, in scheduled tasks as much as elsewhere. The approval card remained for Microsoft 365 tools that send messages or change events. For any other tool that a person should approve, give it the value `ask` in `toolPolicy`.

**Earlier approvals may not carry over.** The built-in Microsoft 365 connector gained three abilities: finding SharePoint sites with `sharepoint_find_site`, searching for flagged email, and marking email read or unread, the last where `scope` includes `Mail.ReadWrite`. Nine of the connector's tools asked for permission again despite an earlier "Always allow", and scheduled tasks were affected too.

**The override for blocked commands isn't offered to scheduled runs.** In the Code tab, a new permission prompt let people allow a command that Auto mode had blocked. Scheduled runs did not ask.

**Interrupted sessions restart by themselves.** A Code session cut off by a quit or an update began continuing at the next launch, without anyone opening it, the same as tasks. Work can therefore run on the organization's model provider with nobody at the computer. Pressing Stop before quitting prevents it.